**Should I add Anthropic as a principal in the KMS key policy for our EFS bucket? I assumed they'd have to be in there.**

No. For Enterprise Frontier Safeguards (EFS, in beta) customer-owned storage on Amazon S3, the key policy in the CloudFormation template names neither Anthropic nor the IAM roles that Anthropic assumes.

The policy lets your own AWS account administer the key. It also permits Amazon S3 to call `kms:GenerateDataKey` for that account and that bucket. S3 Inventory relies on this permission to deliver its daily reports, so keep it.

If you're creating the key with your own tooling, copy the template's policy. **Test setup** doesn't inspect the key policy, which leaves the comparison with the template to you.